Contextual retrieval, in which Claude writes a snippet that situates each chunk of a document for a RAG (retrieval-augmented generation) pipeline, does not require sending the entire document. When the document is too large to fit in a single prompt, you can provide a reduced set of context in its place. Claude Academy's "Claude with Amazon Bedrock" course describes this reduced set as enough information to generate meaningful context without overwhelming the prompt.